**Threat-model worksheet: an expense-receipt agent on Claude Managed Agents (beta)**

A contractor portal lets outside vendors upload receipts, and an agent summarizes each one and files it. This filled-in worksheet checks the agent's input against its capabilities.

**1. Who can write what the agent reads?**
The vendors can. They are outside the team, so each upload is *untrusted input*. The same label would cover support tickets, emails, webpages, search results, repository files, MCP server results, custom tool results that carry outside text, and end-user messages the application relays.

**2. Which of its tools are powerful?**
The agent holds `read`, `grep` and `bash`, and `bash` uses a credential for the ledger API. `read` and `grep`, like `glob`, read files in the sandbox and are not on the powerful list. `bash` is, along with `write`, `edit`, `web_fetch` and `web_search`. MCP tools and custom tools that write or send data also count, as does any tool that uses a credential.

**3. How could the two meet?**
Text inside a receipt can tell the agent to use a powerful tool it holds. Here that tool is a shell with ledger access.

**4. What persists after the session?**
The agent has a memory store attached with the default access, `read_write`. Anything it saves is read by later sessions as trusted memory, including text that began in a vendor's upload.

**5. Actions**

| Finding | Change |
| --- | --- |
| Uploads plus `bash` with a credential | Swap `bash` for a custom tool that does one thing, such as filing one expense |
| `bash` cannot be removed yet | Set its permission policy to `always_ask`, so each call needs approval |
| Writable memory store | Attach it as `read_only`, unless the agent must write to it |